Two or more `text` blocks can come back when `claude-opus-5-6` runs a web search and is also asked for schema-shaped JSON through `output_config.format`. Finding valid-looking JSON in an early block doesn't identify the answer, because that block can hold something Claude wrote around the tool call. For Claude API requests that pair JSON outputs with server tools, position is what counts: read the last `text` block.